**Q: Do I have to write handling for every kind of event that Bedrock streams back from Claude? I only want to show the reply text.**

No. For basic text generation with Amazon Bedrock's `converse_stream`, only the `contentBlockDelta` events matter. They contain the generated text chunks that you display to users. The other events in the stream, such as `messageStart`, `contentBlockStop`, `messageStop` and `metadata`, serve other purposes and can be skipped in this case. In Python, with `response` being the result of your `converse_stream` call, filter like this:

```python
for event in response["stream"]:
    if "contentBlockDelta" in event:
        chunk = event["contentBlockDelta"]["delta"]["text"]
        print(chunk, end="")
```

Any event that isn't a `contentBlockDelta` fails the check and is ignored.